Half the width of a paired-difference confidence interval is the yardstick for how much noise an eval carries on its target metric. For a Claude-powered app about to be tuned, the interval is calculated from the baseline run, using n cases and R reps as they currently stand. R is the rep count that was actually executed for the baseline. The `/claude-api hillclimb` workflow calls the resulting value the noise floor and presents it to the developer before round 1.